Not every departure of a Claude artifact from its folder is guaranteed to show up as a move in Anthropic's Compliance API activity feed (`GET /v1/compliance/activities`). When the artifact is deleted, an account is erased, or some other event takes it out of the folder, a move record may be missing. Moves into, out of or between folders, made by the owner or anyone else and regardless of folder sharing, are what the `claude_artifact_moved` activity type records.